**ActiveCampaign connector: what users can do**

The ActiveCampaign connector for Claude handles email, automation, sales and contact work, according to its Claude marketplace listing. For email campaigns, the listing names three actions: creating, editing and sending. It also says users can build automations and manage their sales pipeline. On the contact side, the listing states that users can organize contacts and add tags.